**Q: I paste "check the style guide" onto the latest user message each turn and strip it from older ones so it doesn't pile up. Is there a cleaner pattern for Claude Fable 5.1?**

Yes. Stripping old reminders edits earlier turns, which fails the Claude API's prefix check on thinking blocks. Send each reminder as a turn-scoped system message, a `role: "system"` entry that the API clears once a later user message exists. In Python:

```python
messages.append(
    {"role": "system", "content": "Check the style guide.", "clear_at": "next_user_message"}
)
```

This is a beta feature requiring the header `mid-conversation-system-clear-at-2026-08-21`. Append a fresh copy each turn and leave the old copies untouched; after clearing, they cost no input tokens. When you need different instructions or tools partway through, send a mid-conversation system message and don't rewrite `system` or `tools`.